A server that sends its Claude API calls back to itself can't complete a turn, and on the development Compose stack of self-hosted Claude Managed Agents this shows up as failing turns or a readiness check that stays `degraded`. The loop starts when `docker compose up` is run in a shell that points at the local server on port 8400, such as the shell prepared for the `ant` CLI. Running `docker compose up -d` again from a shell without that setting fixes it. The setting responsible is `ANTHROPIC_BASE_URL=http://127.0.0.1:8400`.